**Reference card: downloading code execution files in each Claude SDK**

When Claude uses the code execution tool (a sandboxed container for Bash commands and file work), it can create files in the Files API. The Files API is the part of Claude Platform for uploading files and downloading generated ones. Retrieval goes through one HTTP endpoint, `GET /v1/files/{file_id}/content`, and each client spells the call according to its language.

| Client | Call |
| --- | --- |
| CLI | `ant files download` |
| Python | `client.files.download()` |
| TypeScript | `client.files.download()` |
| Ruby | `client.files.download()` |
| C# | `client.Files.Download()` |
| Go | `client.Files.Download()` |
| Java | `client.files().download()` |
| Rust | `client.files().download()` |
| PHP | `$client->files->download()` |

When porting code, note that C# and Go capitalize both names, while Java and Rust call `files()` as a method before `download()`.

**Lifetime.** These files persist until you delete them. Container data is different, as it is retained for up to 30 days.

**Where the tool runs.** Every model offers code execution through the Messages API, whether you call the Claude API, Claude Platform on AWS, Claude Models on Google Cloud (Anthropic managed) or Microsoft Foundry (hosted on Anthropic).

**Data handling status.** Requests to `/v1/messages` that include the `code_execution` tool are not eligible for zero data retention, owing to the container retention of up to 30 days. They are also not eligible for HIPAA.